Release tags of the validate-plugins GitHub Action in `anthropics/claude-plugins-community`, named in the form `validate-plugins/vX.Y.Z`, exist for human reference only. They are not what a consuming workflow points at. The `uses:` line in that workflow takes the full commit SHA of the release:

```yaml
- uses: anthropics/claude-plugins-community/.github/actions/validate-plugins@2b3c4d5e6f7a8b9c0d1e2f3a4b5c6d7e8f9a0b1c
```